The fact-checking desk of a history magazine must verify a long feature against dozens of archival sources. The same desk also runs a small agent that fixes the formatting of a single footnote on request. Should both be able to divide their work among several agents?

Only the first should. Dynamic workflows in Claude Managed Agents suit jobs that split across agents or have many pieces: cross-checking many sources, reviewing hundreds of documents, or repeating one step across many items. The verification agent gets this setting, plus a system prompt line naming the tasks that call for a workflow run:

```yaml
multiagent: {type: "multiagent_20261001", workflows: {type: "enabled"}}
```

Its session needs a budget, because every agent in a run uses tokens. For that same reason the footnote agent goes without, as would any agent whose cost has to be kept down.